**Finding the right Claude Cowork plugin through an interview**

A user who is unsure which plugin, or packaged set of skills, suits their job can let Claude recommend one. Claude asks a few questions about the kind of work involved and proposes the best match, which can be added directly from chat and tried out without leaving the conversation. The interview begins when the user opens a new Claude Cowork conversation and types `/setup-cowork`.